Agent performance that gets better over time with no manual maintenance is a result Anthropic's case study reports for Notion's Claude Managed Agents setup. The mechanism is a feedback loop: after tasks finish, Claude picks out the lessons learned and revises the skills that later sessions will rely on. Those skills are kept in Notion's shared skills database, which completed work flows back into.